# `inferenceCredentialHelperSilentRefreshEnabled` and other renewal requirements

`inferenceCredentialHelperSilentRefreshEnabled` must stay `true` for Claude Desktop to renew a credential helper's expired token in an SSH remote session, and the helper must issue a new token when run again. Other setups have their own requirements: an identity provider must issue a refresh token, and an LLM gateway must answer an expired token with HTTP 401 or 403 (403 needs Claude Desktop 5.11492.5 or later). Nothing is renewed when the host's launcher starts Claude Code or the engine uses an AWS or Google sign-in on the host, since Claude Desktop passes no inference credential.